MailerLite, an email marketing plugin in the Claude marketplace, gives Claude seven tools for groups:

- `list_groups`
- `create_group`
- `update_group`
- `delete_group`
- `get_group_subscribers`
- `assign_subscriber_to_group`
- `unassign_subscriber_from_group`

The first four act on the groups themselves, and the last three concern the subscribers who belong to a group.